**Q: I saw Archera in the Claude marketplace. What does it actually do?**

Archera is listed in the Claude marketplace on claude.com as a connector that links Claude to a company's cloud commitment portfolio on AWS, Azure and Google Cloud. The commitments in question are Reserved Instances, Savings Plans and Committed Use Discounts. Once the connector is added, you can plan, analyze and act on those commitments by talking to Claude in plain language, without opening a dashboard. Archera's listing describes work such as checking portfolio health for each cloud, inspecting individual commitments, exploring savings and spend, and building or applying commitment plans.